**Q: Amazon Bedrock always lets you keep the old computer use tool, right? We're planning to upgrade to Claude Opus 5.6 without touching our agent.**

That exception ends with this model. Bedrock does accept the earlier `computer_20251124` tool for Claude Opus 5.5 and Claude Sonnet 5.5. For Claude Opus 5.6 and Claude Sonnet 5.6, however, the earlier computer use tools return a 400, and that includes Amazon Bedrock.

Both models need the computer toolset, declared in `tools` with no `name`, no display dimensions and no beta header:

```json
{"type": "computer_toolset_20260801"}
```

Your agent loop needs updating too. Calls arrive named after member tools such as `screenshot` and `left_click`, and each `tool_result` you return must echo `"toolset_name": "computer"`.